A data journalist has authenticated with Modal and stored her API key as a secret. She now wonders which folder to stand in, and whether her own machine has to build the container first.

The research agent in Anthropic's claude-cookbooks repository is deployed to Modal with one script, run from the `claude_agent_sdk/` directory:

```bash
cd claude_agent_sdk/
python hosting/modal/modal_app.py
```

The script does three things. It builds the Dockerfile remotely on Modal, so the build happens there and not on her laptop. The build context, meaning the directory whose files the build can use, is `claude_agent_sdk/`, the same as for the local build. The script then starts a sandbox running `serve`. Finally it prints a tunnel URL, which is the address she uses to reach the agent.